**From advice to action**

At a bike rental shop, the owner's AI assistant can explain how to check availability and book a bike, but an employee still has to open the booking system and do both. Olu, the freelance developer, is asked to close that gap.

He needs Tools from the Model Context Protocol (MCP). The MCP specification version 2026-07-28 defines Tools as executable functions that allow models to perform actions or retrieve information. They are one of three primitives, the building blocks provided by an MCP server.

The definition covers both halves of the shop's problem. Checking availability retrieves information, and creating a booking performs an action. Olu writes an MCP server that provides each as a Tool. Prompts would only supply templates or instructions, and Resources would only supply data or content as context.